Optimization Function Selection, a reference within the scientific-problem-selection skill of Anthropic's bio-research plugin, sets out four steps for proposing an alternative impact metric when the standard frameworks don't fit a project. The scientist first explains why standard metrics are insufficient. Second, they define the proposed metric clearly. Third, they provide a value creation index, which has two axes. Fourth, they show how their own project scores on those two axes.